`messages` is a required parameter of a Claude API Messages request, and the Anthropic Java SDK lets a builder omit it when `JsonMissing.of()` is passed to its builder method. The resulting failure depends on which client method sends the request. With `create()`, the error comes from the Claude API. With `createStreaming()`, the method throws an exception because `messages` was omitted.

```java
MessageCreateParams params = MessageCreateParams.builder()
    .maxTokens(1024L)
    .model(Model.CLAUDE_OPUS_5_6)
    .messages(JsonMissing.of())
    .build();
```